`kind`, `pattern`, `sections` and `changed_validated` are the four fields of the verdict that the Python script `prefix_diff.py` attaches to a `MISMATCH` between two consecutive Claude API requests. An example:

```text
kind=system_changed; pattern=system_rerendered; sections=system; changed_validated=system.0
```

The words come from the API's vocabulary for preserved thinking, the check on replayed `thinking` blocks used by models such as Claude Haiku 5.5. The script only guesses `pattern`, though. If the API's own header gives a different answer, the header is the authority.